**We're scripting staff changes in our Zoom Contact Center account, and I'd like to give someone a role, see who has it, and take it away again later. How is that laid out in the API?**

All three actions are under `/contact_center/roles/{roleId}/users`, as listed in the Roles tag of the Contact Center reference in the partner-built Zoom plugin (`anthropics/knowledge-work-plugins`):

```
GET /contact_center/roles/{roleId}/users
POST /contact_center/roles/{roleId}/users
DELETE /contact_center/roles/{roleId}/users/{userId}
```

GET lists the users of a role, with the operation ID `getRoleUsers`. POST on the same path assigns the role (`assignRoleUsers`). Unassigning is a DELETE that adds the user's ID as a final `{userId}` segment, and its operation ID is `deleteRoleUser`.